A home insurance underwriter is reviewing an older house and wants to know how old the roof is and how exposed the property is to climate risk. In Cotality's MCP server, listed in the Claude marketplace, tools named for both subjects share the `at-` prefix. That group has three members:

```
at-get_property_analytics
at-get_property_climate_risk
at-get_property_roof_age
```

By name, `at-get_property_roof_age` matches the roof question and `at-get_property_climate_risk` matches the climate question. The third, `at-get_property_analytics`, is named for property analytics more generally. Insurance is among the workflows Cotality says the server supports, and pulling climate risk scores for a portfolio is one of the example uses in its listing. Access comes through Cotality's support or sales team.